Before term starts, a school administrator's script tries to create Zoom meetings for every class in one run. Some requests are turned away for arriving too fast, and others are rejected because Zoom does not accept what was sent.

These are two separate symptoms in the common-fixes table of the partner-built Zoom plugin from the anthropics/knowledge-work-plugins repository. A 429 rate limit error from the Zoom REST API calls for checking the request rate, and the fix is to implement throttling, which means limiting how quickly the script sends calls. A 400 validation error calls for checking the request body, and the fix is to compare its field formats with the docs. The plugin gives examples of such formats: `start_time` uses `yyyy-MM-ddTHH:mm:ssZ`, and the meeting `type` must be 1, 2, 3 or 8. The administrator therefore slows the loop for the 429s and corrects the fields for the 400s.